A chief financial officer plans to ask Claude for a comparison of his company with its listed competitors, and he wants to know what information to have ready before any cells are filled.

Four questions come first under the comps-analysis skill in Anthropic's anthropics/financial-services repository, which builds comparable company analyses. The first concerns format: "Do you have a preferred format or should I adapt the template style?" The second is "Who is the audience?", such as an investment committee, a board presentation, a quick reference or a detailed memo. The third is "What's the key question?", whether valuation, growth analysis, competitive positioning or efficiency. The fourth is "What's the context?", for example M&A evaluation, an investment decision, sector benchmarking or a performance review. The CFO might answer that he has no preferred format, the audience is the board, the question is efficiency and the context is a performance review.